Before a negotiation call, a general counsel at a small manufacturer asks two things about the vendor's draft: what can we afford to give away, and what did they leave out?

Step 4 of the vendor-agreement-review skill, "Favorable terms and gaps", answers both. The skill is part of the commercial-legal plugin in Anthropic's claude-for-legal repository, and at this step it has Claude produce two short lists.

**Better than our standard** collects terms where the vendor gave more than the team would ask for. The skill calls these "trade bait", useful if something has to be given up elsewhere.

**Missing entirely** collects standard provisions that are absent from the agreement. The skill names the most common ones as assignment restrictions, audit rights (if the team wants them), force majeure and insurance requirements.